**I'm writing our offboarding and service account rotation checklist. Anything special for Claude agents on Google Cloud?**

Add one item for Claude Managed Agents on Claude Models on Google Cloud (Anthropic managed): review every session and deployment that the departing user or the rotated service account created. Access is checked only at creation, so that work carries on after the identity's Google Cloud access is revoked.

The cleanup differs by type. For a scheduled deployment (beta), pause, update or archive it. For a running session, send a `user.interrupt` event with no `user.message` event after it, wait until the status is `idle`, and then archive or delete the session if nobody needs it.